`enumerate(attempts, start=1)` numbers the retries in Python fallback credit recovery (Claude API beta, `fallback-credit-2026-07-01`), so the last one has an index equal to `len(attempts)`. Each attempt is a pair of messages and an optional credit token, and `send` is a helper around `client.beta.messages.create`. Success breaks the loop, `anthropic.BadRequestError` moves to the next pair, and a failure on the final pair is re-raised to the caller.

```python
for index, (retry_messages, retry_token) in enumerate(attempts, start=1):
    try:
        response = send("claude-opus-4-8", retry_messages, retry_token)
        break
    except anthropic.BadRequestError:
        if index == len(attempts):
            raise
```